**Q: I assumed Anthropic runs my custom tools for me. Where does the tool code actually execute in the cost cookbook's agent?**

It executes client-side, in the notebook's own Python code. The Claude Cookbook's Cost Optimization example for the Claude API sends tool calls through one dispatcher, `execute_tool(name, args)`, which branches on the tool name and returns a string. An abridged version:

```python
def execute_tool(name, args):
    cid = args.get("claim_id", "")
    if name in TERMINAL:
        return json.dumps({"recorded": name, **args})
    if name == "get_damage_photos":
        return _photo_metadata(cid) or "No photos on file."
    return json.dumps({"tool": name, "args": args, "result": "ok"})
```

Results are either JSON built with `json.dumps` or plain text. `TERMINAL` is the dict of the four verdict tools, such as `approve_claim`, and those return `{"recorded": name, **args}`. `_photo_metadata` formats photo records as text, and the last line is the fallback for names without a branch.